A team on AWS may want to keep plain Claude API identifiers such as `claude-haiku-5-5` for Claude Haiku 5.5 and stay on Anthropic's first-party model lifecycle. Amazon Bedrock doesn't match that, as it names the model `anthropic.claude-haiku-5-5` and sets its own lifecycle dates. The offering that does match, taking Claude API IDs in dateless form wherever the Claude API has an alias, is Claude Platform on AWS.